**Q: "Control band" in the Claude monitoring loop: what is it and how is it calculated?**

In the Stage 6 monitoring loop of Claude Academy's AI-native SDLC playbook, a control band is a range around a metric's normal level. A deterministic detection script takes that normal level as the mean of the last 30 days of hourly readings. It also computes sigma (σ), the standard deviation, which measures how far readings usually stray from the mean.

The bands are built from those two numbers. The 1σ band ends at the mean plus one σ, the 2σ band at the mean plus two, and so on. With a mean of 0.2 and σ of 0.02, for instance, the 3σ band ends at 0.26. Which band is breached determines whether the script only logs or invokes Claude.